Grace is a backend developer at a logistics firm. Her manager has asked her to make a good shipment-report template available through the team's server, and she isn't sure what order to do things in.

Her server is a Python MCP (Model Context Protocol) server, and MCP prompts follow a set workflow:

1. Write and evaluate a prompt that is relevant to the server's purpose.
2. Define the prompt inside the MCP server using the `@mcp.prompt` decorator.
3. Let the client request that prompt at any time.
4. When the client requests it, provide arguments, which are passed as keyword arguments to the prompt function.
5. The function uses those arguments to customize the prompt content.

For Grace, evaluating the report wording comes first, before the prompt is defined in the server.